# Worked Example: Upgrading Electron Under a Zoom Meeting SDK App

Suppose a developer maintains an Electron app that integrates the Zoom Meeting SDK and decides to move it to a newer Electron release. The version-drift troubleshooting guide in the partner-built Zoom plugin for Claude (GitHub repository anthropics/knowledge-work-plugins) shapes how that developer would proceed.

**Is the change a drift vector?** A drift vector is a kind of change that moves an integration away from its tested dependencies. The developer compares the plan with the guide's four vectors: updates to the Meeting SDK wrapper package, changes to the compiler toolchain for native addons, changes to the Node ABI (application binary interface), and upgrades of the Electron runtime. The planned upgrade matches the last one.

**What does a runtime change call for?** According to the guide, every runtime change should be followed by a rebuild and a smoke test. The developer therefore rebuilds the app on the new Electron version and runs a smoke test, a brief check that the basic functions still work.

**What else gets tested?** The guide's control strategy also includes regression tests, which check that previously working behavior still holds. These tests target callbacks and error codes across five areas, so the developer asks five questions:

| Area | Question for the regression run |
|---|---|
| Join | Do callbacks and error codes behave as before? |
| Start | Do callbacks and error codes behave as before? |
| Audio | Do callbacks and error codes behave as before? |
| Video | Do callbacks and error codes behave as before? |
| Share | Do callbacks and error codes behave as before? |